Fatima, who administers developer tooling, wrote a Claude Code hook to log every database call. Its matcher, the pattern that decides which tools trigger the hook, is `mcp__database-tools__.*`. Developers run queries all day and the log stays empty.

The cause is that `database-tools` is an MCP (Model Context Protocol) server bundled in a plugin named `my-plugin`. A hook matcher written against the bare server key never fires for a plugin-bundled server. The tool has to be referenced by its full name, `mcp__plugin_<plugin-name>_<server-name>__<tool-name>`. For the `query` tool, Fatima's matcher becomes:

```
mcp__plugin_my-plugin_database-tools__query
```

The full name is also what belongs in permission rules, in a skill's `allowed-tools` list and in a subagent's `tools` field, so Fatima should check those places for the same short form.